`### Floor layout - <site>` is an optional part of the config profile in the Claude for Manufacturing plugin, provided for the morning report's floor view. Only one thing writes it: the setup turn of the `daily-production-report` skill. That write happens after the person has confirmed each machine, and the content follows the shape defined in `shared/contracts/floor-layout.md`.